People who host a session of Agent Battle, Anthropic's workshop in which a Claude Managed Agent drives a Minecraft bot, have their own materials in the `anthropics/cwc-workshops` repository, separate from what participants use. A facilitator looking for a runbook opens `HOST.md`. One who needs the fallback path, running the event server self-hosted, uses the script `host.sh`. Participants launch their side with `setup.sh` instead.